A customer can have Anthropic bill the Claude usage that takes place in ClickHouse Cloud, provided that Anthropic already bills the customer's Claude Platform organization directly. To set this up, the customer links that organization inside ClickHouse Cloud, a fully managed analytical database. The arrangement is called linked billing, and it is in beta.